Creating and managing evaluation suites for MCP (Model Context Protocol) servers from Claude involves tools named for suites and for cases. For suites there are `create_eval_suite` and `delete_eval_suite`. For cases there are `create_eval_case`, `create_eval_cases` and `delete_eval_case`. All five appear among the tools of the MCPJam connector, which the Claude marketplace lists for connecting Claude to a user's MCPJam projects.